Thinking, reply text and tool calls all consume tokens when a Claude model works on a request, and a single Claude API setting governs the spending on all three. A developer who changes it expecting only the reasoning to shrink or grow may see the text and the tool calls move too. How the change is shared out varies from one model to the next. The setting in question is effort.